Switching from her browser back to the terminal, a freelance designer named Ingrid tends to keep typing for a moment. A Remote Control confirmation is waiting in Claude Code, and she fears a leftover keystroke will answer it before she has read it.

Claude Code 2.1.281 improved that confirmation: its options are briefly inactive again after the terminal window regains focus, so a key pressed while switching back cannot answer it. Ingrid can return to the window, read the prompt, and then choose deliberately.

She also works with attachments through Remote Control, and the same release changed how those are fetched. Attachment downloads now reuse connections and skip files that were already downloaded in the session.